Every quarter, a platform engineer at a managed detection provider runs a script that bumps each model string in the company's services to the newest version. One alert-summarizing service in Python calls Claude Mythos 5.1, and the script proposes this edit:

```python
model = "claude-mythos-5-1"  # Before
model = "claude-mythos-5-2"  # After
```

The ID is right, but one check comes first: the engineer confirms that the organization has access to Claude Mythos 5.2 before merging the change. Claude Mythos 5.2 is the counterpart to Claude Fable 5.2 and has the same capabilities, but it is available only to organizations verified through Anthropic's verification programs. The Cyber Verification Program is one example of such a program. With access confirmed, the engineer can switch the ID and work through the remaining migration steps for Claude Mythos 5.2.